Voice and tone are informed indirectly by a brand's visual elements, so design files have a place in a search for brand material. Queries such as "design tokens", "component library", "brand kit", "brand design system" and "style guide" are used to locate them. The platform on which those file searches run is Figma, and they belong to the discover-brand skill in the Brand Voice plugin that Tribe AI built for Claude Cowork.